**Worked example: an Equity Research Tear Sheet with three comps**

An analyst asks for an Equity Research Tear Sheet on a company and names three comparable companies (comps). The request is handled with the tear-sheet skill from the S&P Global plugin in anthropics/financial-services on GitHub.

The skill's plan starts with queries that do not depend on comps: profile and market data (Query 1), historical financials (Query 2), segments if available (Query 2b), valuation and consensus (Query 3), the most recent earnings call (Query 4), and stock returns over 1 month, 3 month, 6 month, 1 year and YTD (Query 5). Because this analyst supplied comps, Query 6 also applies, once per comp:

```
[Comp company] market cap EV/Revenue EV/EBITDA revenue growth
```

Incomplete results from any query call for narrower follow-ups.

Claude is told to save results immediately. If segment data was returned, the files are:

```
/tmp/tear-sheet/company-profile.txt
/tmp/tear-sheet/financials.csv
/tmp/tear-sheet/segments.csv
/tmp/tear-sheet/valuation.csv
/tmp/tear-sheet/consensus.csv
/tmp/tear-sheet/earnings.txt
/tmp/tear-sheet/peer-comps.csv
```

`financials.csv` holds raw values, `valuation.csv` the multiples and `consensus.csv` the estimates. Stock performance has no file because it goes straight into the document, and `segments.csv` would be absent had no segment data come back.

Next comes the Valuation Snapshot, the sheet's centerpiece, where NTM means next twelve months:

| Metric | Trailing | Forward (NTM) |
|---|---|---|
| P/E | | |
| EV/EBITDA | | |
| EV/Revenue | | |
| P/FCF | | |
| Dividend Yield | | |

Three comps meets the 3+ threshold for a "Peer Median" column, whereas two comps would each get their own column. Had the analyst named no comps, a Peer Median column would still appear if the tools returned peer data; otherwise the table would carry only the company's multiples.